A management consultant flies most weeks and belongs to several airline and hotel rewards programs. When he books in a hurry, he often forgets to type in his membership number. Otto Travel, a plugin for booking business travel inside Claude, addresses that step. Its Claude marketplace listing says loyalty numbers are "added automatically" to every reservation, so according to the listing he does not need to enter the number again for each flight or hotel. Among the tools that the plugin lists, two are named for loyalty programs: `read_loyalty_programs` and `write_loyalty_program`. The booking tools that make reservations are listed alongside them, including `book_flight`, `book_hotel` and `book_car`.